**Upgrading from Claude Haiku 4.5 to Claude Haiku 5.5. I figured all Haiku models discard past-turn thinking. True?**

No, the default differs by version. Claude Haiku 4.5 keeps only the turn in progress, but Claude Haiku 5.5 keeps thinking blocks from all earlier turns. It shares that default with:

- Claude Opus 4.5, 4.6, 4.7, 4.8, 5, 5.5 and 5.6
- Claude Sonnet 4.6, 5, 5.5 and 5.6
- Claude Fable 5, 5.1 and 5.2
- Claude Mythos 5, 5.1 and 5.2, and Claude Mythos Preview

After the upgrade, earlier-turn thinking that you send back uses the context window and is billed as input, where Claude Haiku 4.5 stripped it without billing. Thinking block clearing changes the default if you want it.